**Q: I'm fairly new to this. I assumed that calling GET on a file's ID in the Claude Files API would give me the file itself. Is that how it works?**

No, that request returns information about the file. In the Claude Files API, GET `/v1/files/{file_id}` is the Get File Metadata operation. To fetch the content, add `/content` to the end of the path, which makes it the Download File operation:

```
GET /v1/files/{file_id}            # Get File Metadata
GET /v1/files/{file_id}/content    # Download File
```

The two calls share a method and differ only in that final segment. Downloading also has a restriction: only files generated by a tool, such as the code execution tool, can be downloaded.